After a weekend maintenance window, a survey-analysis product behaves oddly. Its agent still starts, still searches the web and still calls an MCP tool, then goes silent partway through the job. Nothing in the event stream reports a failure. The product runs on a self-hosted Claude Managed Agents server, and its workers were shut down during maintenance.

The missing workers explain the pattern. On a self-hosted server, sessions start even without a worker. MCP and web tools don't need a worker, so those steps succeed. At the first call that does need one, the session stalls, and it does so with no error.

The remedy is to keep a worker polling each environment. A product with separate environments for staging and production needs one polling staging and one polling production.